**Runbook: moving an Argo CD MCP tunnel stack with your own CA to a new cluster**

Scope: the Claude Enterprise MCP tunnel stack, deployed by Argo CD, with certificates that come from your own CA. These steps cover how to handle the setup component, which creates the Secret that stores the certificates.

**Starting state.** The chart values carry `setup.skip: true`, set after the very first sync. The skip is there because the component cannot check your CA or domain against the tunnel. Were it to run after someone changed the CA's Secret or `tunnel.domain`, the running pods could receive a certificate that the tunnel doesn't trust.

**Step 1: keep the CA's Secret separate.** On the new cluster, as on the old, the CA's Secret stays out of the Application's manifests. Inside them, a prune or a cascading delete could remove it.

**Step 2: allow one setup run.** Change the chart values:

```yaml
setup:
  skip: false
```

Run one full sync.

**Step 3: restore the skip.** Set `setup.skip` back to `true`.

**Other events that use steps 2 and 3.** A new cluster is one of four cases that need this single run. The remaining three are:

- The Secret that the component created has been lost.
- You have a new CA. The run happens at the sync in the procedure for replacing your own CA.
- The tunnel ID or domain is new. The run happens at the sync that corrects a wrong MCP tunnel domain or ID.

In each of them the sequence is the same: `false`, one full sync, then `true`.